A city transit planner has made slides with ridership bars for two bus routes. Council members will glance at them for a few seconds, and he worries that a small difference looks enormous.

When an analysis includes charts, the validate-data skill in Anthropic's Data Analyst plugin has Claude assess them. It checks that axes start at appropriate values, which means zero for bar charts. It checks that scales are consistent across charts meant for comparison and that each title accurately describes what is shown. It also asks whether a quick reader could be misled, and whether truncated axes, inconsistent intervals or 3D effects distort perception.

The planner gives `/validate-data` his charts and their underlying data. A bar axis starting above zero, or different scales on the two route panels, would fall under these checks and belong in the report's Visualization Review section.